**Q: How do I turn off the "How is Claude doing this session?" prompt in Claude Code? Or at least see it less?**

To disable this prompt, which is the session quality survey, set:

```
CLAUDE_CODE_DISABLE_FEEDBACK_SURVEY=1
```

The survey is also disabled when any of `DISABLE_TELEMETRY`, `DO_NOT_TRACK`, or `CLAUDE_CODE_DISABLE_NONESSENTIAL_TRAFFIC` is set, so with one of those in place it is already off.

If you want to control how often it shows up without removing it, set `feedbackSurveyRate` in your Claude Code settings file. Its value is a probability between `0` and `1`, so a smaller number makes the survey appear less often.